Priya runs marketing at a small furniture company, and every time she asks Claude for a new slide deck she pastes in the same paragraph: the hex codes, the heading font, how cards should look. She still ends up correcting colors by hand.

What she needs is a design system in Claude Design. A design system records a brand's colors, typography, components, and layout patterns, and Claude then applies them to every new design and deck. Priya doesn't have to write those rules out herself. Claude extracts them from assets she supplies, such as a codebase, existing slide decks, or other design references. Her current sales deck would work as source material.

The feature is in beta on Pro, Max, Team, and Enterprise plans. It's on by default for Pro, Max, and Team, while on Enterprise an owner has to turn it on first.